`review_date` is a string field on `org_security_control_attestation_updated` activities, which the Activity Feed of Anthropic's Compliance API uses for changes to Security posture attestations. It holds the attestation's end date: the UTC day, written as an ISO 8601 date, on which the attestation is due to end. The field is absent in two cases, when the attestation was saved with no end date and when it was cleared.